`anthropic-workspace-id` arrives as a header on Claude API responses, and its value is a workspace ID. The ID belongs to the workspace that the API key or access token behind the request resolved to. Reading it shows which workspace the request counted against. That information helps when the `anthropic-ratelimit-tokens-*` headers are reporting a workspace's per-minute token limit.